Halting a whole Claude Managed Agents (beta) session by accident is easy: an interrupt with no thread ID hits the primary thread and every other thread that isn't archived. Workflow runs are different. Where a session has dynamic workflows, no run ends on an interrupt, targeting a run's thread stops nothing, and a run thread's pending tool calls can't be relied on to close as other child threads' calls do. To stop just one thread from Python, put `session_thread_id` in the `user.interrupt` event:

```python
client.beta.sessions.events.send(
    session.id,
    events=[{"type": "user.interrupt", "session_thread_id": thread.id}],
)
```